**I'm new to Claude Code and just added the Sonatype Guide plugin, which is supposed to check my dependencies for security problems. What do I actually type to make it do something?**

First make sure your API token from guide.sonatype.com is set in the `SONATYPE_GUIDE_TOKEN` environment variable. After that, you use the plugin by writing prompts. Its Claude marketplace listing suggests four to try:

- "What vulnerabilities exist in log4j 2.14.0?"
- "Scan my package.json for vulnerable dependencies"
- "What's the most secure version of lodash?"
- "Evaluate the quality and licensing of this npm package"

The first two look for known vulnerabilities, in one named version or across a project's dependency file. The third asks for a version recommendation, and the last requests a component evaluation.